/project-health is a command included in the InHeat Control plugin for Claude. It produces a weekly health report for one InHeat project.

```
/project-health
```

The command is one of three components in the plugin; the other two are the Inheat Control connector and the "control" skill. InHeat Control is read-only, and it is meant for InHeat customers in the European Union.